`.p/{width}` is the suffix for a partial hash tile or entry bundle in the Access Transparency transparency log (beta, Compliance API). A partial tile is superseded as the tree grows and is served with `Cache-Control: private, no-store`. After the tile fills, requesting its earlier partial form can return `404` although the full tile exists. tlog-tiles assigns the fallback to the full tile to the client, and standard clients already perform it.